**Finding recent artifacts and spotting simulated charts**

*Q: Can Claude Code figure out which artifact I had open recently if I don't remember its name? Also, one of my charts is marked as simulated, and I didn't ask for that.*

Both come from Claude Code 2.1.336, released December 3, 2026. That version added the time you last opened each artifact to the Artifact tool's list, so that Claude can find what you opened recently.

The marking is the work of the dataviz skill bundled with Claude Code. The release updated that skill to mark charts drawn from made-up values as simulated, and to put the mark on the chart itself. It also updated the skill to keep a bar's end label to one number.